Tracking down a bug that a user reported, by searching for and watching the session replay, can be done from the terminal. So can studying how features are used, spotting regressions that follow a deployment and bringing high-impact issues to the surface. These are the capabilities that the Claude plugin marketplace listing claims for the LogRocket plugin, which connects Claude Code to LogRocket.